**Communication style of Claude 4 and later models**

Claude 4 and later models, a group that includes Claude Haiku 5.5, communicate concisely and directly, and they need explicit direction. Prompts first written for Claude Haiku 3 or Claude Haiku 3.5 were aimed at models that came before this group. Migrating from either one to Claude Haiku 5.5 therefore includes reviewing those prompts, using the prompting guidance for Claude Haiku 5.5 and the general prompting best practices as the reference.